A graphic designer who is new to the command line lets Claude Code work in auto mode on her portfolio site. When a command got blocked, she used to copy the raw shell text into a search engine to work out what it would have done before deciding how to answer.

The prompt that follows a block gives her more to go on. Claude Code 2.1.353 (December 18, 2026) improved it in two ways. First, it shows Claude's description of the command, so she can read what the command was meant to do. Second, it comes up only when auto mode gives a reason for the block.

The second point matters when no prompt appears: auto mode may have blocked a command without giving a reason, and in that case this prompt isn't shown.